Given a stored event, a support engineer at a dental scheduling company wants to find the original Anthropic record behind it. The current converter generates a fresh random ID for each row and discards the incoming one, so the trail is lost.

Security posture activities from the Compliance API each have an `id`. The mapping to OCSF (the Open Cybersecurity Schema Framework, an open schema for security events) targets version 1.6.0 and copies that `id` unchanged to `metadata.uid`:

```json
{ "metadata": { "version": "1.6.0", "uid": "activity_01Kp5RvNd8Wc3TgMy6BxQf4Z" } }
```

The placement depends on the version. In OCSF 1.7.0, `metadata.uid` identifies the OCSF event itself, and `metadata.original_event_uid` is the attribute that holds the identifier from the originating system. A pipeline that validates against 1.7.0 puts the activity's `id` in `metadata.original_event_uid`.